**Three alterations that break verification**

Removal, insertion, and substitution all produce the same result for a certain class of field in a served Access Transparency event: the check against the Claude Compliance API's beta transparency log fails. It fails regardless of which entry (leaf) the log actually stores for that event. The guarantee holds on any verifier that rebuilds a leaf version, or schema, whose field set includes the field concerned. The fields protected this way are the optional leaf fields, such as `user_profile_id` in version `0x02`.